**A conversation between two engineers about document types for Claude API citations**

*Junior:* I'm adding citations to our meeting assistant, so Claude's answers point to the passages behind them. The Claude API supports three document types for this. Does it matter which I pick?

*Senior:* It decides two things: how the content gets cut into citable chunks, and how a citation reports its location. What are you sending?

*Junior:* Agendas written as prose, PDF reports and call transcripts.

*Senior:* That's one of each. Prose and simple text documents fit the plain text type. The API splits plain text into sentences automatically, and citations come back as character indices counted from 0.

*Junior:* And the reports go in as PDFs.

*Senior:* Yes, as long as they contain text. The API extracts the text, breaks it into sentences, and locates citations by page number. Pages are counted from 1, so don't reuse your character logic.

*Junior:* Some older reports are photocopies that someone scanned.

*Senior:* A scan without extractable text can't be cited. Claude can't cite images, and that includes `claude-opus-5-6`, the model we call. The PDF type is meant for files with text content.

*Junior:* Couldn't transcripts be plain text too?

*Senior:* Then they'd be chunked by sentence. Custom content is the type recommended for transcripts, lists, special formatting, or any case where you want more granular citations. You supply a list of blocks, the API does no additional chunking, and citations refer to block indices counted from 0. One speaker turn per block would give us citations at the level of turns.

*Junior:* So my display code handles characters, pages and blocks.

*Senior:* Right, and only the page numbers start at 1.